`ppc-channel-strategy` is a skill in the Automations.app PPC & Paid Media Skills plugin, which the Claude marketplace lists. It plans PPC (pay-per-click) and paid media across three areas: paid search, paid social, and retargeting. The listing gives its use cases as selecting channels, funnel roles, or first tests.